**Which SDK call registers our bucket, and what arguments does it need? Python, EFS, S3.**

Use `client.beta.organization.external_storage.create(...)` in the Anthropic Python SDK. It registers an Amazon S3 bucket for customer-owned storage in Enterprise Frontier Safeguards (EFS, in beta) and takes two arguments: `display_name` and `provider_config`, which identifies the bucket.

```python
import anthropic

client = anthropic.Anthropic()

storage = client.beta.organization.external_storage.create(
    display_name="Claude retention",
    provider_config={
        "type": "aws",
        "account_id": "111122223333",
        "bucket_name": "acme-claude-retention",
        "region": "us-east-1",
    },
)

print(f"id: {storage.id}")
print(f"status: {storage.status.type}")
```

The returned object is an External Storage, Anthropic's record of the bucket. Read its ID from `storage.id` and its state from `storage.status.type`. Before running the script, put an access token with the `org:admin` scope in `ANTHROPIC_AUTH_TOKEN` and unset `ANTHROPIC_API_KEY`.